**Where's the version parameter on `client.beta.sessions.create`? I see `agent` and `environment_id`, but nothing obvious for picking an agent version.**

The version choice lives inside the `agent` argument. Agents in Claude Managed Agents (beta) are versioned resources, and the form of the value you pass determines which version the session runs. A plain ID string gives you the latest version, while an object with `type`, `id` and `version` pins the session to the version you name. Both forms in the Python SDK:

```python
# Latest version
session = client.beta.sessions.create(
    agent=agent.id,
    environment_id=environment.id,
)

# Pinned to version 1
pinned_session = client.beta.sessions.create(
    agent={"type": "agent", "id": agent.id, "version": 1},
    environment_id=environment.id,
)
```

The `type` value in the pinned form is the literal string `"agent"`. Amazon Bedrock users should note that most session samples need changes on that platform.